**Q: Surely the request that triggers compaction is the cheapest place for a cache-invalidating change in a Claude session, since the history is about to shrink?**

It's one request too early. Anthropic measured long issue-triage sessions on an earlier Claude model that doesn't run the prefix check, switching from low to default effort and adding one tool:

- mid-session: $0.95 USD per session
- on the request that triggered compaction: $0.92 USD
- on the first request after compaction: $0.75 USD

The triggering request still carried the whole conversation and wrote it to the cache again. Accuracy stayed within run-to-run noise.

On a model that does run the prefix check, editing `tools` can return a 400 error, so add the tool in a message (beta).